Session transcripts that stay stored until you delete them are part of how Claude Managed Agents works, since each session is a stateful resource. Zero data retention (ZDR) eligibility does not extend to Managed Agents, apart from self-hosted Managed Agents under Legacy ZDR. Developers can reach the feature on the Claude API, on Claude Platform on AWS, and on Claude Models on Google Cloud (Anthropic managed), and its status on all three is beta.